A developer planning Claude Message Batches (asynchronous groups of Messages API requests) on Claude Opus 5.6 or Claude Sonnet 5.6 cannot count on the beta that lifts the `max_tokens` cap to 300,000, because neither model supports it. That beta is `output-300k-2026-03-24`, which Java SDK code enables through `.addBeta("output-300k-2026-03-24")` on the outer `BatchCreateParams` builder for `client.beta().messages().batches()`. Getting the raised cap from it means choosing a supported model other than those two.